**Four example uses of agentic coding tools**

Anthropic's guide on scaling agentic coding across an organization names four example uses of agentic coding tools, which are AI systems that act as autonomous coding agents. The four are modernizing legacy codebases, accelerating onboarding, automating incident response, and enabling non-technical contributors. The list is not meant to be complete: the guide says these use cases "only scratch the surface of what's possible."